The agent in Claude Desktop on 3P is the Claude Code engine that the app runs for sessions in the Claude and Code tabs. It passes `HTTPS_PROXY`, `HTTP_PROXY` and `NO_PROXY` to programs it launches on the device, such as hooks. Whether the proxy is used then depends on each program: one that does not honor those variables connects directly if the network allows it.